# How to build the network allowlist for Claude Desktop Code sessions

The `allowedEgressHosts` key produces the network sandbox for shell commands in Code sessions. Its limits on shell commands hold only where the sandbox is running.

**1. Pick the key name.** Use `allowedEgressHosts` in general. On a Claude apps gateway, and for Claude Desktop versions before 19.28495.0, use the earlier name, `coworkEgressAllowedHosts`. An earlier version of the app ignores the newer name.

**2. List the hosts that sandboxed commands need.** The network sandbox is restricted to the hosts on the list.

**3. Check for calls to your provider or collector.** When a shell command or an HTTP hook calls your inference provider, `api.anthropic.com`, or your OTLP collector, that host has to be listed.

**4. Keep Claude Code's own connections separate in your plan.** Its inference, telemetry, and plugin update connections run outside the sandbox. So do Claude's simulator tools if you turn on the iOS Simulator, and Claude's scripts if you allow Code Mode where you require the sandbox.

**5. Account for Web Fetch.** The key also generates `WebFetch` allow rules for the same hosts, apart from entries that open a host to Web Fetch alone. These are allow rules, and they don't block other hosts, so the list is not a limit on Web Fetch by itself.

A list that contains `*`, combined with an unset `allowedWorkspaceFolders`, causes Claude Desktop to turn on neither the network sandbox nor the filesystem sandbox.